A web developer wrote "always run prettier after every edit" in her project's `CLAUDE.md`, the markdown file Claude Code loads at session start. She wants the formatting to happen reliably, every single time.

Anthropic's June 18, 2026 article "Steering Claude Code" flagged this "Every time X, always do Y" pattern as one to move elsewhere. If a behavior should happen reliably, like running prettier after every edit or posting to Slack on completion, the article advised using a hook in `settings.json` instead. A hook fires on a lifecycle event such as a file edit, and it is triggered deterministically. The article gave the reason this way: "The model choosing to run a formatter is different from the formatter running automatically." She should register the formatter as a hook rather than leave it as a written instruction.